claude.ai is where plugin marketplaces for a Claude Enterprise organization are created, connected to a repository and deleted. The Plugins API has no endpoint for any of those three actions. What it does with existing marketplaces is read them, through `GET /v1/organizations/plugin_marketplaces` and `GET /v1/organizations/plugin_marketplaces/{marketplace_id}`, and set the default installation setting of an organization marketplace, through `POST /v1/organizations/plugin_marketplaces/{marketplace_id}`.